**Q: I don't like "might or might not return an error." How do I get a defined outcome for stale thinking blocks on Claude Sonnet 5.5?**

You have two recommended routes. One is to go append-only: change nothing already sent in `system`, `tools` or `messages`, so replayed `thinking` blocks always match. The other is to set `prefix_mismatch_behavior`, because a request that sets this field opts in to enforcement of the Claude API's preserved-thinking check. If you do neither, write your client to handle both cases, a 400 and no error, since with the field unset Claude Sonnet 5.5 might give either. Choosing to drop mismatched thinking is not a fix: it silently loses that reasoning, and re-creating it can increase output tokens.